**Q: I've been integrating batches for a while, and my understanding is that in scvi-tools, poor batch mixing and over-correction call for different fixes. Is that right?**

That's right, and the quick-diagnosis table in the scvi-tools troubleshooting guide of Anthropic's bio-research plugin treats them as separate symptoms. When batches do not mix, the likely cause it gives is too few shared features. The quick fix is to increase the number of highly variable genes (HVGs) and to check the gene overlap between batches. Over-correction has a different likely cause, which is integration that is too aggressive. For that symptom the table recommends switching to the scANVI model and supplying it with labels. In short, more HVGs and an overlap check address under-mixing, and scANVI with labels addresses over-correction.